**Requirements for "Enhancing RAG with contextual retrieval"**

"Enhancing RAG with contextual retrieval," the Claude Cookbook guide published September 13, 2024, lists these system requirements:

- Python 3.8+
- 4GB+ of available RAM
- About 5-10 GB of disk space for vector databases
- Docker installed and running, which is optional and used for BM25 search

The expected completion time is 30-45 minutes. API costs come to about $5-10 for a run through the full dataset.